Machine hours for each operation should come from the strongest evidence available. A cited routing matching the part and revision is preferred; one written for a different revision counts as superseded and is displayed but never used for pricing. Next come actuals from closed jobs, excluding those marked `probable_standard`, then hours derived from the confirmed geometry estimate (always by the feature path, and by the CAM path when Fusion and plant cutting data exist), and last a first-principles figure that names what would firm it up. Claude for Manufacturing's quote-build skill documents this four-rung ladder in `reference/hours-ladder.md`.